# Worked Example: A Commission-Reconciling Skill

The skill authoring reference in Anthropic's Small Business plugin (repository anthropics/knowledge-work-plugins) illustrates its rules with a skill that checks carrier commission files.

**The description.** This frontmatter field alone decides whether the skill fires, so the reference ranks it above anything in the body. "Reconciles commission data." is too generic. The stronger version pairs a concrete action with the owner's own trigger phrases:

```
Matches the monthly carrier commission file against what's booked in
the CRM, flags anything off by more than USD 5, and drafts a chase email
per carrier. Use whenever the owner mentions commissions, the carrier
file, reconciling what they're owed, or says the monthly statement
came in.
```

**The fallback.** Working with zero connectors is a hard design requirement, because small business owners have too much tool sprawl for anything else. The skill says so plainly, without apology:

```
No connector for your carrier portal. Forward me the monthly statement email
and I'll do the rest — same output, one extra step for you.
```

Other usual fallbacks are a CSV or XLSX upload, pasted text, web research, or files the owner sends manually.

**The findings.** "Some discrepancies" is unusable, while "USD 412 on the Continental file, line 34" can be acted on. A missing figure is reported as missing, by name, and never invented, since owners forward these outputs to banks and accountants. The wording is the owner's rather than accounting or marketing register, and the skill offers one preferred path plus an escape hatch instead of three options.

**The approval gate.** A gate is a pause for the owner's consent, and it states what will happen first:

```
6 chase emails, one per carrier, totaling USD 2,340 in discrepancies,
from your address. Send them?
```

A bare "Ready to proceed?" is, in the reference's words, a rubber stamp. Three to five gates per skill is healthy; nine is worse than doing the task by hand.